Where does the site filter go when code calls Claude through the Messages API? It goes on the tool itself, in the request. A recipe assistant that should read only a few cooking sites would list them on its `web_search` or `web_fetch` tool, in the field for permitted hosts, `allowed_domains`. An assistant that merely has to avoid certain sites would list those in `blocked_domains` instead. Both fields are Available, not Beta, for all models in this API.